To make your own audio act as the microphone in a Zoom meeting on Windows, four steps are needed, in order: create the audio source object, fetch the audio helper, hand the source to the helper, and join. The Zoom plugin's Windows Meeting SDK guide "Send Raw Data", in the anthropics/knowledge-work-plugins repository, builds the source as a class implementing `IZoomSDKVirtualAudioMicEvent`. The helper comes from `GetAudioRawdataHelper()`, and the registration call is `setExternalAudioSource`.

```cpp
// virtualMic implements IZoomSDKVirtualAudioMicEvent
IZoomSDKAudioRawDataHelper* audioHelper = GetAudioRawdataHelper();
audioHelper->setExternalAudioSource(virtualMic);

// Join meeting - your audio will be the "microphone"
meetingService->Join(joinParam);
```